**Where does a workspace's new Sealed Safety Data end up after I point `safeguards_storage` away from our S3 bucket, and is the switch instant?**

It isn't instant. When you use the Admin API to set `inference_data_privacy.safeguards_storage` to type `internal`, you detach the customer-owned bucket, and a detach takes time to apply, just as an attach does. Once the change has taken effect, the workspace's new Sealed Safety Data goes to Anthropic-managed storage. The exception is a workspace that returns to Legacy Zero Data Retention (ZDR).

The setting changes more than the storage location. With `safeguards_storage` set to `internal`, the workspace comes off Enterprise Frontier Safeguards (EFS, in beta) altogether. Keep your bucket, and Anthropic's access to it, until you have deleted the bucket's External Storage (Anthropic's record of the bucket) and that delete has finished.